**Exercise with solutions: a publisher's three jobs on Claude Opus 5**

A publisher runs three jobs on Claude Opus 5 and wants them on Claude Opus 5.6. Decide what happens to each.

**Job A** is a batch that sets `max_tokens`, the output cap, to 200,000 and sends the `output-300k-2026-03-24` beta header. The chapters it produces would fit within 128,000 tokens.

**Job B** is a batch with the same header whose output must run well past 128,000 tokens in one turn.

**Job C** is an interactive editor that sends `speed: "fast"` to request fast mode.

*Solution A.* On Claude Opus 5.6 the header doesn't help: any batch request with `max_tokens` over 128,000 returns an error. The job can migrate once it asks for 128,000 tokens or fewer.

*Solution B.* This job remains on Claude Opus 5, where the header raises the cap to 300,000. The answer would be identical for a workload on Claude Opus 5.5, 4.8, 4.7 or 4.6, or on Claude Sonnet 5.5 or 5: it stays on its current model.

*Solution C.* The outcome depends on the platform, so the publisher checks fast mode availability before switching. Claude Opus 5.6 has fast mode on Claude Models on Google Cloud (Anthropic managed) and Claude Models on Google Cloud (Google managed). If fast mode isn't available for the request, `speed: "fast"` returns an error. In that case a team coming from Claude Opus 5 or Claude Opus 5.5 has two options: use Claude Opus 5.5, or run Claude Opus 5.6 at standard speed.